*Experienced with LLM billing, new to Claude Managed Agents. I assumed per-request usage is just input and output tokens. Is prompt caching visible anywhere?*

It is. The `span.model_request_end` event has a `model_usage` object with four counts, two of them about the cache:

```json
"model_usage": {
  "cache_creation_input_tokens": 0,
  "cache_read_input_tokens": 6656,
  "input_tokens": 3571,
  "output_tokens": 727
}
```

The object exists for cost tracking and efficiency analysis. In this example the request read 6656 tokens from the cache, created no cache tokens, and had 3571 input tokens and 727 output tokens. If you convert these counts to money, look up the rate for your model, because the price of a cache read differs by model and no single figure holds for all of them.